**FAQ: when does a hill-climbing loop pause instead of running?**

The `/claude-api hillclimb` workflow improves a Claude-powered app in rounds: change something, re-run a fixed eval, compare scores. Several conditions interrupt that cycle on purpose.

*Can I sign off on every change?*
Yes. With `approve_each_round` set, each round presents its diff and a one-line rationale, and the eval waits until you say yes.

*What happens if I say no?*
The round is counted as reverted, and your reason is written to the round's `change.md`.

*Why did the run stop and ask for `--approve-harness`?*
The round's patch edited a path listed under `harness_paths` in `_state.json`, the loop's state file. Any patch that reaches one of those paths stops the next run. You should be shown the diff, and the round proceeds only after your OK, never unattended.

*The dry run found 58 cases and the plan says 60. Is that close enough?*
No. Ahead of the full pass, the runner prints the scope it really resolved, as case count × reps × model × estimated cost, and that printout is compared with the approved plan. A case count that differs from the plan is a stop, not a warning to note and move past.

*Nothing needed approval, yet the round is on hold. Why?*
A canary may have failed. When a pass is expensive or will run with nobody watching, a single case goes first, and its errors and latency are set against the baseline's. A degraded profile means the round is held, which costs one case rather than the whole set.